After switching to streamed responses, a golf tee-time booking bot starts logging JSON parse failures whenever Claude looks up the weather. The code tries to parse each incoming chunk of tool arguments as a complete object.

Those chunks are fragments. In the Claude Messages API, a `tool_use` content block holds Claude's request to run a tool. When such a block is streamed, its deltas have the type `input_json_delta`, and each one carries a partial JSON string in `partial_json`:

```json
{"type": "content_block_delta","index": 1,"delta": {"type": "input_json_delta","partial_json": "{\"location\": \"San Fra"}}
```

This fragment stops inside the city name, with no closing quote or brace, so a parser rejects it. The bot should treat `partial_json` as plain string data, append the fragments of that block in order, and parse the combined string once the block's `content_block_stop` event arrives.